The Unify plugin, once connected to Claude, is meant to run outbound, meaning sales outreach to prospects, from end to end. Its Claude marketplace listing names four parts of that work. Users build target lists, enrich contacts with verified emails and phone numbers, draft personalized sequences, and sync it all back to their CRM, the customer relationship management system.